**Q: Subject and standard fields in `lesson.json` for a science lesson. What goes in them?**

In the `k12-lesson-plan-creation` skill from Anthropic's anthropics/k12-teacher-skills repository, `lesson.json` is the file that holds a lesson's content, and the science mapping fills three such fields:

- `shared.subject` is `"Science"`.
- `shared.standard_code` and `shared.standard_text` carry the Performance Expectation, verbatim.

The Performance Expectation is the standard that the lesson addresses; `MS-LS2-3` is one example of an NGSS Performance Expectation code that a teacher might specify. Because the mapping says verbatim, Claude is instructed to copy the standard exactly as written, with no paraphrasing or shortening.